**Q: QuickBooks is telling me odd things through the connector: zero expenses with a 100% margin, and no employees even though I have staff. How does Anthropic's small-business plugin handle these?**

Its connector notes cover both cases for Intuit QuickBooks. In the response from `profit_loss_quickbooks_account`, the fields `totalExpenses`, `grossProfit` and `grossProfitMargin` report 0 / 100%, while the rows and `monthlyBreakdown` carry the real figures, so those are the parts to read.

On payroll, `qbo_payroll_get_company_payroll_readiness` can answer `has_employees: false` while `qbo_payroll_get_employees` returns a `total_count` for the same company. The plugin tells Claude to read both answers, report both, and stage nothing while readiness says not ready.